The memory pattern gives a Claude API agent a directory of files that Claude reads from and writes to. What is stored in that memory directory survives process restarts. Memory is the choice when state has to carry from one session to the next, as opposed to state that only needs to last for the length of a single conversation.